**Q: Our office manager barely touches her Claude Team seat. Can I move her leftover usage to my account, or could we let two part-timers share that seat?**

Neither is possible. On the Claude Team plan, usage limits can't be transferred from one member to another or shared between members, so whatever the office manager leaves unused can't be passed to you. Seats can't be split either: each seat is for one named individual, which means the two part-timers would each need their own. If you need more capacity for yourself, the Team plan offers Premium seats with more usage than Standard, and your organization can enable usage credits for work beyond the included limits.